# Troubleshooting articles and known issue articles compared

The `/kb-article` skill in the customer-support plugin of Anthropic's knowledge-work-plugins repository has two templates that begin from symptoms. A troubleshooting article diagnoses and resolves a specific problem. A known issue article documents a known bug or limitation together with a workaround.

| | Troubleshooting | Known issue |
|---|---|---|
| Title | The problem as the user sees it | `[Known Issue]: [Brief description]` |
| Fields under the title | None | Status, Affected, Last updated |
| Sections in order | Symptoms, Cause, Solution, Prevention, Still Having Issues? | Symptoms, Workaround, Fix Timeline, Updates |

After Symptoms, the templates diverge. Troubleshooting continues with a brief, non-jargon Cause and a Solution that holds a primary fix as Option 1 and an alternative as Option 2. The known issue template moves to a Workaround, which may read "No workaround available", then a Fix Timeline and a list of dated Updates. Its Status field takes one of four values: Investigating, Workaround Available, Fix In Progress or Resolved.

For troubleshooting articles, the skill says to lead with symptoms and not causes, since customers search for what they see. It asks for multiple solutions when possible, with the most likely fix first, and for a "Still having issues?" section that points to support. When the root cause is complex, the customer-facing explanation stays simple.

A known issue article has its own opening formula: "Some users are experiencing [symptom]. Here's what we know and how to work around it." An FAQ article, by contrast, opens with "[Question in the customer's words]? Here's the answer."